The enablement team at a Claude Enterprise organization builds an internal gallery of good workflows from employees' Claude sessions. Staff keep mentioning tasks they finished with Claude in the browser, yet the gallery has no category for them, and someone proposes asking people to paste their transcripts in by hand.

The Compliance API can supply them. On September 18, 2026, its local session endpoints, which cover sessions on users' machines, began also returning transcripts of Claude in Chrome sessions. This was released in beta for Claude Enterprise organizations.

No new credential is involved: the existing Compliance Access Key works, with the `read:compliance_user_data` scope. Each of these sessions is identified by the `product_surface` value `claude_in_chrome`. The gallery's developer adds that value to the list of recognized surfaces and gives those transcripts a category of their own.